The marketing team at a bicycle retailer wants Claude to draft launch presentations, and Tomás, who administers Claude Desktop on third-party (3P) there, prefers a web console to configuration files. Design and Slides, which let users ask Claude for designs and slide decks, can be switched on in the Enterprise Admin Console:

1. Open **Organization settings > Desktop 3P > Capabilities**.
2. Turn on **Artifacts**. The **Design** and **Slides** switches then appear beneath it.
3. Turn on **Design**, **Slides**, or both.
4. Click **Save changes**.

If Tomás wants marketing to differ from everyone else, he can use a group's permission policy. It has the same switches, and for that group its settings override the organization's settings. Both features are off by default and need Claude Desktop 4.16336.0 or later.